**The tutorial I'm following uses `claude-3-haiku-20240307`**

*First week with the Claude API. I copied the model name from an old tutorial and the request fails. Did I type it wrong?*

The spelling is fine, but the model is no longer available. `claude-3-haiku-20240307` is Claude Haiku 3, which Anthropic deprecated on February 19, 2026 and retired on the Claude API on April 20, 2026. Deprecation was the stage when it still worked but had a retirement date assigned. Since retirement, requests to it fail.

Put `claude-haiku-4-5-20251001` where the tutorial has the old name. That ID is Claude Haiku 4.5, the replacement Anthropic recommends for Claude Haiku 3.